`delegation_result_policy` is an optional field of the `ccr_agent_created` activity, which records a new Claude Code agent in the Claude API's compliance feed (GET `/v1/compliance/activities`). It says whether members review results before Claude posts them, for Claude Tag tasks that use a member's personal connectors. With "choice" each member chooses, with "review" members review every result, and with "direct" reviewing every result is not offered. The policy takes effect only on the Enterprise plan, and the field is omitted when the agent has no value of its own.